**`get_meeting_assets` (Zoom MCP tool)**

`get_meeting_assets` is a tool on the main Zoom MCP server bundled with the partner-built Zoom plugin for Claude. The tool catalog in the plugin's `zoom-mcp` skill lists one key parameter for it, `meetingId`, and marks that parameter as required. Calling the tool needs the OAuth scope `meeting:read:assets`, which the skill describes as "View a meeting's assets".

```text
get_meeting_assets  meetingId: "MEETING_ID_OR_UUID"
```